**Settling whether a campaign's leads are moving**

A Slack debate about lead progress can be settled against the CRM, where each lead is a prospect record created from a campaign response:

```text
@Claude compare the leads the June campaign created against the ones that reached a queue, and post which ones stalled and at what stage.
```

The reply lists the stalled records with the stage where each stopped. A similar question about ownerless leads and their waiting times reveals the one to chase first. Both run in Claude Tag, in a channel with a go-to-market connection like Salesforce or HubSpot.